**Q: I finally got Claude Code installed through our TLS-inspecting corporate proxy. Is there anything else to configure so it works on this network?**

One more setting: `NODE_EXTRA_CA_CERTS`. Set it to your corporate CA bundle, the PEM file with the proxy's certificate authority, so that Claude Code's own API requests trust the same certificates.

On macOS or Linux:

```bash
export NODE_EXTRA_CA_CERTS=/path/to/corporate-ca.pem
```

In Windows PowerShell:

```powershell
$env:NODE_EXTRA_CA_CERTS = 'C:\path\to\corporate-ca.pem'
```

Replace the example path with the real location of your file. The step applies on Windows too, even though the PowerShell installer relied on the Windows certificate store for its download. If you don't have a PEM file with the proxy's root CA certificate, ask your IT team for one.